**Q: We have SSO set up for our Claude Enterprise org, so I can just tell the developers to sign in and their accounts will get created, correct?**

That depends on how single sign-on (SSO) is configured. If your Claude Enterprise organization's SSO is login-only, signing in does not create accounts, and each user has to be invited manually. Developers who haven't been invited won't get an account by logging in.

Check the configuration before you announce anything. Enable JIT (just-in-time) provisioning or SCIM provisioning first, and only then direct developers to log in. This matters during a Claude Code migration from Claude Console, where every user needs a Claude Enterprise account.